**Mods in Claude Code 2.1.300: drawing, viewing and reacting**

A mod extends Claude Code, Anthropic's agentic coding tool, through hooks that fire on events, calls on a `$` object, and interface elements such as `Text`. Version 2.1.300 widened all three.

For display, a mod's prompt decorations gained `virtualText`. Text supplied this way is drawn in the prompt box but never becomes part of the draft or of the prompt that is submitted. The `Text` element gained a `dir` prop for right-to-left text. On Windows and in VS Code's terminal, the rows of such an element read in that direction and sit flush right.

For navigation, a mod can put an agent's transcript in the main view when the user asks for it, and then go back:

```js
$.ui.view({ agentId })  // show that agent's transcript in the main view
$.ui.view({})           // go back
```

For events, the release introduced one hook and extended another. The new `prompt.change` hook is raised when the text in the prompt box changes without a typed edit. That covers a recalled history entry, a clear, an undo, and a fill made by a plugin.

The existing `agent.spawn` hook gained more control over workflow agents. Before 2.1.300 it could only refuse a workflow agent. From 2.1.300 it can also rewrite that agent's `prompt` and `model`, so a mod author who objects to how a workflow agent is set up can change those two values and is no longer limited to refusing it.